Where should queue checks and session stops run for self-hosted Claude Managed Agents (beta)? Run them somewhere other than the worker host, in monitoring or operations tooling that authenticates with your organization API key. Either that key or the environment key is accepted by the statistics and stop endpoints. The reason for the separation is exposure: agent tool calls can reach a credential scoped to your whole organization if the worker host has `ANTHROPIC_API_KEY` set.